Inside a ferry operator's office network runs the Git server that holds the timetable app, and its name resolves to a private address. The engineer connecting agents to it first needs to find out who manages that name's DNS records, because self-hosted Claude Managed Agents has a different setup for each answer.

If the ferry operator controls the records, the engineer lists the hostname under `git.allowed_hostnames` in the settings file and adds it to `git.private_hostnames` too. The `git.private_hostnames` entry carries no port.

If an outside party controls the records, such as a contracted IT firm, the engineer uses the host's IP address instead. The address goes into `git.allowed_hostnames`, and the repository URLs given to sessions use that IP address as well.

In both cases, the engineer applies the change after editing the settings file.